Export first, then delete. That order matters for projects in Claude's new projects experience, because removing such a project takes its remote sessions with it, and chats continuing in those sessions can be affected. The ability to delete these projects and their files was added on December 11, 2026, to Claude Platform's Compliance API.